**My dashboard plots `claude_chat_viewed` per hour and has holes during busy chat periods. Should I re-run those exports?**

The holes alone don't justify it. In the Compliance API Activity Feed, the `claude_*_viewed` activity types, `claude_chat_viewed` among them, follow each app's loading pattern. An hour that has chat messages and no view activities doesn't by itself indicate missing data. Activity volume in general is not a completeness check. Judge an export by how it was fetched: confirm that the traversal paginated correctly to the end, and rely on the overlap or reconciliation pass used with window polling, the pattern that reads periods bounded by `created_at.gte` and `created_at.lt`.